**`client.organization.workspaces.create` and `list` (Anthropic TypeScript SDK)**

`client.organization.workspaces.create` makes a new workspace in an organization when using the Anthropic TypeScript SDK. It takes a params object, calls POST /v1/organizations/workspaces, and returns a `Workspace`. The method `client.organization.workspaces.list` enumerates the organization's workspaces. It likewise takes a params object, calls GET /v1/organizations/workspaces, and returns a `WorkspacesPage`. The type after each arrow below is the method's return type.

```
client.organization.workspaces.create({ ...params }) -> Workspace
client.organization.workspaces.list({ ...params }) -> WorkspacesPage
```